To produce an income statement, balance sheet or cash flow statement that compares one period with another and analyzes the variances, Anthropic offers a skill named `financial-statements`. It is part of the finance plugin in the GitHub repository `anthropics/knowledge-work-plugins`. Its output is not financial advice, since the skill only helps with the workflow. Its instructions say, "All statements should be reviewed by qualified financial professionals before use in reporting or filings."